**Letting Claude see the running app**

Nadia is fixing a signup page whose layout breaks after submission. Her routine is tedious: refresh the page in her browser, describe to Claude what looks wrong, paste in server logs, wait for a fix, and repeat.

The Browser pane in Claude Code Desktop, the Code tab of the Claude desktop app, removes the go-between work. When she runs her dev server, the local server that serves her app during development, in the desktop app, her app opens in the Browser pane. Claude can view the running app, test endpoints, inspect logs, and iterate on what it sees, so she no longer has to relay each symptom by hand. The same pane can also open external sites. A Pro, Max, Ultra, Team, or Enterprise subscription is required to use the Code tab.